# Decision guide: retry now, or fix something first?

Several Claude Code errors end with a second attempt. They differ in whether you have work to do before that attempt.

| Message in Claude Code | Before the retry | The retry |
| :- | :- | :- |
| `no longer leads where it did` | Nothing | Ask Claude to try again |
| `Could not confirm that working directory "<cwd>" is the directory that this command was permission-checked in` | Nothing | Ask Claude to try again |
| `This call was interrupted before it returned a result` | Decide whether you still need the result | Ask Claude to run the call again if you do |
| `their editor did not confirm in time that it had saved their own changes to the file` | Save the file in VS Code | Ask Claude to make the edit again |
| `EIO: the drive did not confirm that it stored the new content` | Check that the drive has free space and is working | Make the change again |
| `The sandbox could not create <dir>, a folder it must protect from the command, because the temp disk is full` | Free space on the temp disk or repair it | Have Claude run the command again |

The first two rows need only a new request. The interrupted call is the one case where the retry is optional, since it depends on whether the output still matters to you.

The last three rows put a step of yours first. The editor message appears after you accept a diff (a proposed set of changes) in VS Code, and saving comes before the new edit. The two storage messages concern different places: `EIO` concerns the drive that was to store the new content, while the sandbox message concerns the temp disk.